**Auto mode review of `SendMessage` messages**

In Claude Code's auto mode, the classifier reviews messages sent with `SendMessage`, the tool agents use to message each other, before Claude Code delivers them. The review extends to structured protocol messages, such as a shutdown request. When the classifier blocks a message, that message isn't delivered. Some messages skip the review, so check which ones before you rely on it. This applies to the messages exchanged in agent teams, an experimental feature that is disabled by default.